# Design note: one account for a multi-researcher program

**Context.** A research program has many researchers and collaborators working on AI alignment, and it wants free API credits from Anthropic's External Researcher Access Program. The question is whether each person should apply separately or the program should apply as a whole.

**Decision.** Set up a single account that represents the entire program and apply on its behalf. This is the arrangement Anthropic recommends for programs with multiple researchers and collaborators.

**How it works.** The program fills in the standard application form at https://forms.gle/pZYC8f6qYqSKvRWn9, giving details about the team and the research topic. On approval, Anthropic allocates the credits to one Claude Console organization ID. The program then decides how to share them, distributing the credits flexibly among its researchers.

**What the single organization allows.**

- Collaborators can easily be added when they join and removed when they leave.
- Usage across the whole team can be monitored.
- The program can ensure that its members comply with Anthropic's policies.

**Handling change.** A program's needs may shift significantly over time, for example if the team grows well beyond the size described in the original form. In that case the program should submit an updated application, which opens a discussion about potential adjustments to its allocation. An adjustment is something to be discussed and is not promised, so plans should rest on the existing allocation until Anthropic agrees to a different one.